Naming a single Claude Tag agent in a Google Cloud attribute condition, IAM grant or VPC Service Controls rule requires its full subject. Wherever the string comes from, first verify that it begins with your organization's **Subject prefix**. An agent is Claude's identity in one Slack channel, so the first place to look is that channel's **Advanced** tab in Claude's admin settings. Cloud Audit Logs are the fallback when nothing appears there, but only once a first token exchange has taken place.